Priya maintains a skill that formats her marketing team's weekly campaign reports. She has rewritten its instructions and wants to publish the revised files under the skill that she already has on the Claude API, without setting up a separate one.

The Create Skill Version endpoint of the Claude API fits this job, because it makes a new version of an existing skill from uploaded files. Priya sends a `POST` request to this path, with her skill's ID in place of the placeholder:

```
POST /v1/skills/{skill_id}/versions
```

The revised files travel in the request body as form data under the parameter `files[]`. They must share one top-level directory that has a SKILL.md file at its root. A successful call returns a `SkillVersion` object that describes the new version.